`tools`, the request field defining what Claude may call, must stay the same when a Claude API request resumes a turn containing a server tool call that has not run. Server tools are those Anthropic executes. After a `pause_turn` stop, leaving out the waiting tool produces a validation error. After a turn that mixed a server tool with a client tool, leaving it out produces a 400 whose message ends, for web fetch, with ``but no `web_fetch` tool was provided``.